**Q: I keep seeing `/debug-zoom` mentioned alongside Claude plugins. What is it, and where does it come from?**

`/debug-zoom` is a slash workflow in the Zoom plugin, a partner-built Claude plugin for planning, building, and debugging Zoom integrations. The plugin lives in the GitHub repository anthropics/knowledge-work-plugins, and this workflow is implemented as a skill defined in `partner-built/zoom-plugin/skills/debug-zoom/SKILL.md`. Its job is to debug a broken Zoom integration by isolating the point where it fails and then routing you into the Zoom references that apply to that failure. The skill describes its aim as debugging Zoom issues "without wandering through the entire docs set," so you are pointed at the relevant material instead of reading everything Zoom has documented.